**`readinessProbe` and `livenessProbe` in the Claude Code runner recipe**

Both probes in the Kubernetes recipe for Claude Code self-hosted runners (public beta on Team and Enterprise plans) target `/healthz` on port 8080:

```yaml
readinessProbe:
  httpGet:
    path: /healthz
    port: 8080
  initialDelaySeconds: 5
  periodSeconds: 10
livenessProbe:
  httpGet:
    path: /healthz
    port: 8080
  initialDelaySeconds: 30
  periodSeconds: 30
```

With these values, Kubernetes restarts a runner that isn't serving within about 90 seconds. Nothing answers on the health port until the runner has registered and finished its startup checks. If the pod's events show liveness failing during startup, raise its `initialDelaySeconds` or add a `startupProbe`.